An agent at a property management firm keeps its notes in a memory store. Dele, who maintains the Ruby code around it, runs a job that processes that store, and he wants to decide each time whether the result lands in a fresh store or replaces the contents of the one he passed in.

The feature is dreaming, which the Anthropic Ruby SDK began to support in version 1.56.0 (2026-07-16). The choice Dele wants arrived later: version 1.62.0 (2026-08-13) added `output_behavior` to dream creation. It selects between creating a new memory store and updating the input store in place.

On versions 1.56.0 through 1.61.0 the SDK supports dreaming without that parameter. Dele therefore needs 1.62.0 or later, and he sets `output_behavior` when he creates the dream.